# A Conversation About `claude-mythos-preview` and an Open Retirement Date

**Priya:** Our prototype on the Claude API calls `claude-mythos-preview`. Its retirement date says "To be announced." Can we leave it alone?

**Marcus:** Look at the state instead of the date. It was deprecated on June 9, 2026. In Anthropic's lifecycle, Deprecated means functional but no longer recommended. That differs from Active, which is fully supported and recommended, and from Legacy, where a model stops getting updates and might be deprecated later. The final state is Retired: unavailable, with requests failing.

**Priya:** It answers our requests fine today.

**Marcus:** Anthropic's warning is that deprecated models are likely to be less reliable than active ones. Moving the workload to an active model is how we keep the highest level of support and reliability.

**Priya:** Which Mythos or Fable models are active?

**Marcus:** Six. `claude-mythos-5-2` and `claude-fable-5-2` have tentative retirements not sooner than November 9, 2027. For `claude-mythos-5-1` and `claude-fable-5-1` it is September 1, 2027, and for `claude-mythos-5` and `claude-fable-5` it is June 9, 2027.

**Priya:** Is any other model deprecated?

**Marcus:** One more, `claude-opus-4-5-20251101`. It was deprecated on November 23, 2026 and has a set retirement date on the Claude API of January 22, 2027. Our reporting service uses it, so that deadline is already known.

**Priya:** What order do we work in?

**Marcus:** All usage of a deprecated model has to reach its recommended replacement or another active model before retirement. We test each application thoroughly on the new model well in advance, change the code as soon as possible, and keep checking the deprecation documentation, where the preview model's retirement will be announced.